# How to Rename a Federation Rule and Check the Result (Claude API)

A federation rule binds an external OIDC identity to Anthropic so that it can be exchanged for an OAuth access token. These steps rename one through the Claude API's Update Federation Rule endpoint.

**1. Get the right credential.** Run `ant auth login --scope org:admin`, or use a workload identity federation rule, to obtain an OAuth access token with `org:admin`. Admin API keys do not work. An OAuth token manages rules whose `oauth_scope` is `workspace:developer` or `workspace:inference`; other scopes may need a Console session.

**2. Choose a slug.** Names use lowercase letters, digits and hyphens, as in `prod-deploy-pipeline`, the name in the example response. A name is 1 to 255 characters long and unique within the organization; a duplicate returns 409.

**3. Send the update**, with the OAuth token in `$ACCESS_TOKEN`:

```bash
curl https://api.anthropic.com/v1/organizations/federation_rules/$FEDERATION_RULE_ID \
    -H 'Content-Type: application/json' \
    -H 'anthropic-version: 2026-10-21' \
    -H "Authorization: Bearer $ACCESS_TOKEN" \
    -d '{"name": "prod-deploy-pipeline"}'
```

On GitHub Actions, GitLab, Buildkite, Terraform Cloud and Google issuers, a rule whose stored match does not yet constrain tenant identity needs a conforming `match` in this same request, even for a rename.

**4. Read the reply.** Success is HTTP 200 with a JSON `FederationRule` object. Check `name`, then look at `updated_at` and its partner `updated_by_actor_id`. Creation and archiving have matching pairs: `created_at` with `created_by_actor_id`, and `archived_at` with `archived_by_actor_id`. Example timestamps look like `2024-10-30T23:58:27.427722Z`.

The issuer appears as `issuer_id` and `issuer_name`. No update can change `issuer_id`, because it is immutable.